The `client.Files` service in the Claude API Go SDK exposes five methods for the Files API: `Upload`, `List`, `Delete`, `Download` and `GetMetadata`. The method that adds a file is called `Upload`, not `New` or `Create`, and it takes an `anthropic.FileUploadParams` struct.

```go
meta, err := client.Files.Upload(ctx, anthropic.FileUploadParams{
    File: anthropic.File(f, "upload_me.txt", "text/plain"),
})
```

In this call, `f` is an opened file. The Files API is out of beta, so `client.Files` needs no beta header with SDK 1.65.0 or later.